At the end of guided setup, the owner of a Claude for Government organization is shown the organization's complete readiness checklist, whose checks are explained in the Readiness documentation. The place where the organization setup wizard displays this whole list is its fifth and last step, which is named **Finish**.